Gusto, Asana and Google Drive are the connectors suggested for administering a performance review cycle in Claude Cowork. A connector lets Claude work directly with a tool. The user adds one for each tool Claude should use and controls permissions and access. Gusto pulls the roster, reporting lines and review-cycle dates so the packet is built for the right people. Asana, which is optional, reads review-cycle tasks and deadlines so nothing slips between self-review and calibration.